**One run of exam-forecast, stage by stage**

The exam-forecast skill belongs to the law-student plugin in Anthropic's claude-for-legal repository and forecasts exam emphases from a professor's earlier exams. Its instructions to Claude follow this sequence.

**Stage 1: Load context.** The skill reads `~/.claude/plugins/config/claude-for-legal/law-student/CLAUDE.md` to learn the class, professor and exam format, plus the syllabus if one was captured.

**Stage 2: Take in the exams.** The student provides them as PDFs, pasted text or file paths, and may add a current syllabus to show coverage to date. The sample size is confirmed. If a professor's name appears on the uploads, patterns are matched by that name, since same-professor exams give the strongest signal. Otherwise subject and structure guide the match. Claude does not prompt for the name, though a student is free to volunteer it.

**Stage 3: Analyze each exam.** Every paper is examined for question count, length, time limit and open- or closed-book status. Claude also logs which topics were tested and in what proportion, the style of question (issue-spotter, single-issue deep, policy essay, short-answer MBE-style, or a mix), how fact-heavy the patterns are, recurring traps, and the ratio of policy to doctrine. Unusual structures, such as essays combined with MBE (Multistate Bar Examination) questions or a moot court scenario, are recorded as well.

**Stage 4: Compare across exams.** The skill identifies what is stable and what varies, and it notes absences. Material taught in class but never examined still deserves review, without heavy weight. Material examined before but absent from the current syllabus is probably not returning.

**Stage 5: Forecast.** The patterns are joined with the current syllabus to yield subject weights, format, the professor's hobby horses (favorite recurring topics) and a study emphasis.